**We show a "buy credits" banner whenever the Claude API returns 402. That catches every customer who needs to pay, doesn't it?**

No, it misses one group. In Claude Platform OAuth linked billing (beta), where your app charges requests to a customer's linked Claude organization, an organization can link before it has set up billing. Until it does, requests billed to it return 403 `user_profile_not_billable`. The 402 `linked_organization_spend_limit_reached` goes to an organization that has billing set up but no credit when the request arrives.

Both customers need the same step: buying credits on their Billing page in the Claude Console. A purchase can take some time to apply, so if either code comes back afterward, try again later. The 403 has other causes too, including your request's credential, so check those before you display the banner.